Token counts convert to words differently depending on a Claude model's tokenizer. These rough figures help in sizing a context window:

- 1M tokens on the current tokenizer, introduced with Claude Opus 4.7: about 555k words, or 2.5M Unicode characters
- 1M tokens on models before Claude Opus 4.7: about 750k words
- 200k tokens: about 150k words

All of these are approximations.